After a crash or a fatal startup error, Claude Code emits a final result to the TypeScript Agent SDK application, and its totals may be zeroed. This result also lacks the count of queued messages sent with `origin: { kind: "human" }` that other results report on Agent SDK v0.3.242 or later. Code that handles `SDKResultMessage` therefore has to allow for the field being absent and not only for a number. The missing field is `queued_turn_count`.